**Sending static headers to your own proxy**

Running your own proxy between a Claude apps gateway and a provider can call for fixed header values to travel to that proxy. The Claude Code 2.1.277 release, dated September 18, 2026, covered this case with a setting on gateway upstreams. The static headers go into a map that the release added as optional, named `headers:`.